"Status never updates after failure" reads the bug ticket at a company that transposes sheet music for choirs. The tester saw an error event on the agent's stream, checked again, and found the session still listed as active. She assumed that the platform had lost track of its state.

The ticket can be closed. In Claude Managed Agents (beta, header `managed-agents-2026-04-01`), a session with async tools may have open scripts when an error occurs. Many errors stop only the agent and leave those scripts open. As long as they remain open, a status of `running` after a `session.error` event is the expected behavior.

The app should therefore not count on every `session.error` to move the session out of `running`. If the team wants the open scripts to end, it interrupts the agent.